Debugging ranked among the most common use cases in Anthropic's internal testing of shareable session pages, according to its June 18, 2026 report. The typical case is an incident: the logs are worked through, and a page goes up with an error-rate chart, a timeline and suspect commits. As the investigation progresses, the page is republished with the latest information. Anthropic says nobody then has to "walk us through what the agent found", because the team and stakeholders share one view and context. These pages are artifacts, built by Claude Code.